**After a deploy I'd like to log which version of our custom Claude Skill is now the most recent. Is paging through the full Skills list the only way?**

There's a direct lookup. In the Python SDK, `client.skills.retrieve()` takes a `skill_id` and returns the details of that one Skill. The newest version's ID is in `latest_version_id`. The same object holds the human-readable label in `display_name` and the creation time in `created_at`.

```python
client = anthropic.Anthropic()

skill = client.skills.retrieve(skill_id="skill_01AbCdEfGhIjKlMnOpQrStUv")

print(f"Skill: {skill.display_name}")
print(f"Latest version: {skill.latest_version_id}")
print(f"Created: {skill.created_at}")
```